The clinical-trial-protocol skill in Anthropic's anthropics/healthcare GitHub repository names the regulatory references that a protocol should cite. They are 21 CFR Part 50 (Protection of Human Subjects), 21 CFR Part 56 (Institutional Review Boards), either 21 CFR Part 312 for drugs or 21 CFR Part 812 for devices, ICH E6(R2) Guideline for Good Clinical Practice (November 2016) and the WMA Declaration of Helsinki (2013). Claude adds further FDA or EMA guidance relevant to the intervention or indication. CFR stands for Code of Federal Regulations.